# A Working Day with Anthropic's Engineering Plugin

This timeline follows one engineer through four slash commands of the engineering plugin from the anthropics/knowledge-work-plugins repository.

**Morning.** The engineer runs `/standup`, which builds a standup update out of recent activity: commits, PRs, tickets and chat. Connected tools let it pull recent commits, PR activity and ticket updates. An engineer with nothing connected says what they worked on, and the plugin formats that account.

**Late morning.** A teammate's pull request needs attention, so the engineer passes its link to the review command:

```
/review https://github.com/org/repo/pull/123
```

A pasted diff or a pointer to files would serve as input too. The result is a structured review that covers security, performance, correctness and style.

**Afternoon.** A bug report arrives. The engineer types `/debug` followed by a description of what is going wrong, as in `/debug Users are getting 500 errors on the checkout page`. The structured session works through reproduce, isolate, diagnose and fix, in that sequence.

**Before the release.** With a new version ready, the engineer asks for a pre-deployment checklist:

```
/deploy-checklist auth-service v2.3.0
```

The checklist is customized to the service and to what is changing. It has the engineer verify tests, review changes, check dependencies and confirm the rollback plan before the deploy goes out.